**Q: I sent a `status: "running"` result for a slow tool on the Claude Messages API and expected a `wait` call, but Claude called a different tool of mine. Did I break something, and when do I deliver the slow result?**

Nothing is broken. Claude calls the wait tool when it has nothing else to do or say until a result arrives. If it has other work, it can call your other tools instead, which is one of the benefits of async tools. Answer those calls as you normally would. Once the slow tool finishes, put its result, a second `tool_result` block for the original call, in the next message that you send. For example, if a test run completes while Claude is using another tool, the test outcome goes in your next message.